Asking for a service tier and being served by one are recorded separately in OpenTelemetry traces of Claude's Messages API. To see the tier that actually handled a call, which the response reports in `usage.service_tier`, read `anthropic.response.service_tier` on the `anthropic.messages.create` span. To see what the application asked for in `service_tier`, read `anthropic.request.service_tier`. A span without that second attribute can simply mean that the request left `service_tier` unset, since the Claude API and the Anthropic SDK omit it in that case.